**Which thinking mode should I use on current Claude models?**

*I'm adding extended thinking to my Claude Messages API calls. I see more than one thinking type. Which should I pick for Opus 4.6 or newer?*

Pick adaptive thinking. It is the recommended extended thinking mode on Fable and Mythos 5, 5.1 and 5.2, on Opus 4.6 and later, and on Sonnet 4.6 and later. You request it through the `thinking` object in the JSON body, and it takes no token budget:

```json
{
  "model": "claude-opus-5-6",
  "max_tokens": 16000,
  "thinking": {"type": "adaptive"},
  "messages": [{"role": "user", "content": "Plan a database migration"}]
}
```

The other form, `"type": "enabled"` with a `budget_tokens` number, is meant for models older than those.